**Questions Employees Ask About "Auto" in the Claude Model Picker**

**What is Auto?**
Auto is the model picker's name for a model router that Anthropic introduced in beta for Claude Enterprise on December 14, 2026. It works in the unified Claude experience, where chat and Cowork are brought together, and it chooses among Claude Haiku 5.5, Sonnet 5.5, and Opus 5.5.

**Why did it become my default?**
An admin turned it on. Auto is opt-in only, and admins can enable it either for the whole organization or for custom roles. For the members covered, it then becomes the default in the model picker.

**Can I still choose a model myself?**
Yes. Members who have Auto can switch to any other model that is available to them.

**Why don't I see it?**
Your admin may not have enabled it for your organization or your role. Members on Efficient mode don't have access to Auto. In addition, at the December 14, 2026 beta launch it was not yet available for some organizations, among them those using zero data retention, a HIPAA-ready configuration, or customer-managed encryption keys.

**What has a customer said about rolling it out?**
Dan Powell, Head of Platform at Tourplan, described it in terms of training: "From a rollout perspective, the new model router takes away a decision we’d otherwise have to train every user on. Staff get the right model for the job without having to think about it."